Changing top-level `effort` between Claude API requests invalidates the cached messages. To adjust effort for upcoming turns and keep that cache, append an empty system message (`role: "system"`, `content: []`) whose `output_config` carries the new `effort`. This feature is called per-message effort and requires the beta `mid-conversation-output-config-2026-07-01`. It runs on Claude Opus 5, 5.5 and 5.6, Claude Sonnet 5.5 and 5.6, Claude Fable 5.1 and 5.2, Claude Mythos 5.1 and 5.2, and Claude Haiku 5.5 with thinking on. The `...` below stands for the effort value.

```
{"role": "system", "content": [], "output_config": {"effort": ...}}
```